A vendor of data-notebook software installs its product in whichever cloud a customer prefers. Claude writes long analysis scripts through a tool call, and the team wants them to appear progressively instead of after a silent wait, wherever the product runs.

Eager input streaming, enabled with `eager_input_streaming: true` on the tool definition, stops the buffering of tool input. It is available for all models on six platforms:

- Claude API
- Claude Platform on AWS
- Claude Models on Google Cloud (Anthropic managed)
- Amazon Bedrock
- Vertex AI
- Microsoft Foundry

Two exceptions need handling. Older Bedrock deployments (Opus 4.5 / 4.6, Sonnet 4.0 / 4.5, Haiku 4.5) have returned 400 on the field, so drop it there if they do. A proxy or gateway in front of the API may reject it too.

Unbuffered input can be truncated or invalid, so validate it against the schema and run tools only when `stop_reason` is `tool_use`.